The Step 6 gate is the point where the month-end-prep skill in Anthropic's small-business plugin makes Claude hold before exporting the close packet, the final artifact that the business owner files or shares with their accountant. Claude waits until the owner acknowledges every flag, either by resolving it ("categorize this as office supplies") or by explicitly deferring it ("mark that as 'to review later'"). Exporting with open flags, the skill warns, "bakes errors into the record."